**`--no-invoker-iam-check` and `--allow-unauthenticated` for Claude apps gateway**

`--no-invoker-iam-check` and `--allow-unauthenticated` are the two Cloud Run flags that admit the unauthenticated requests Claude apps gateway needs, since the gateway handles sign-in itself.

* `--no-invoker-iam-check` turns the invoker check off, leaves no `allUsers` binding to manage, and works under Domain Restricted Sharing.
* `--allow-unauthenticated` grants the `run.invoker` role to `allUsers`, and is the option for organizations that disallow the first flag.

Whichever you pick, keep `--ingress` set so the service stays limited to your corporate network.